The product lead for a museum guide app complains that a visitor's first question to Claude takes longer than the ones after it, because a long set of exhibit notes must be processed first. Anthropic describes a way to reduce this latency: pre-warming the prompt cache, which stores the processed state of a prompt for reuse by requests that start with the same prefix. The app sends a request with an explicit cache breakpoint and this setting:

```
max_tokens: 0
```

That request processes the prompt and writes it to the cache without generating anything. If the app runs it at session start, for example while the visitor is typing, the first real request hits a warm cache. The cache has a limited time-to-live, and the 5-minute version counts from the start of the request.